To make a chat-ops bot feel instant, a developer at a real estate platform queries Claude organization events right up to the current second, then starts the next query from that point. Every request succeeds, yet the bot sometimes never reports an event.

The cause is the upper bound in window polling of the Compliance API's Activity Feed. A `created_at.lt` value too close to the present drops late-indexed activities silently and permanently. Once `created_at.gte` advances past such an activity, no later window can recover it.

Activities are queryable within 1 minute of occurring. That figure is the documented indexing lag, not a soft recommendation, so `created_at.lt` belongs at least 1 minute in the past. Security posture activities can take longer than 1 minute to become queryable. The developer moves the bound back, overlaps windows by a few minutes, and deduplicates on the activity `id`.